Chats in a trivia-night question writer run for dozens of turns, and each request resends the long instructions plus everything said so far. The developer wants to choose by hand where reuse happens and wonders whether each past message needs a tag.

Explicit cache breakpoints, part of prompt caching in the Claude Messages API, need two markers here. One `"cache_control": {"type": "ephemeral"}` goes on the long system prompt's text block, and one goes on the last text block of the latest user message. Earlier user and assistant turns carry no marker. With the Python SDK:

```python
client = anthropic.Anthropic()

response = client.messages.create(
    model="claude-opus-5-6",
    max_tokens=1024,
    system=[
        {
            "type": "text",
            "text": "...long system prompt",
            "cache_control": {"type": "ephemeral"},
        }
    ],
    messages=[
        {"role": "user", "content": [{"type": "text", "text": "List the planets."}]},
        {"role": "assistant", "content": "Mercury, Venus, Earth, Mars..."},
        {
            "role": "user",
            "content": [
                {"type": "text", "text": "Good to know."},
                {
                    "type": "text",
                    "text": "Tell me more about Mars.",
                    "cache_control": {"type": "ephemeral"},
                },
            ],
        },
    ],
)
```

The system automatically uses the longest previously cached sequence of blocks.